Backlog management is one of the capabilities of the Craft.io integration for Claude, as described on its Claude marketplace listing. It lets Claude create, update and prioritize work items in all of a user's workspaces on Craft.io, the product management platform. The details it covers include statuses, priorities, sprints, labels and custom fields.